To have Claude Code run your repo's `scripts/install_pkgs.sh` whenever a cloud session starts or resumes, two pieces matter. The path must work from any working directory, which `$CLAUDE_PROJECT_DIR` handles by pointing at the repository root. The trigger must cover only those two events, which `"matcher": "startup|resume"` does. Together they form a SessionStart hook in `.claude/settings.json`:

```json
{"hooks": {"SessionStart": [{"matcher": "startup|resume", "hooks": [{"type": "command", "command": "bash \"$CLAUDE_PROJECT_DIR\"/scripts/install_pkgs.sh"}]}]}}
```

This approach applies outside a project's threads. In Anthropic-hosted environments, threads and sessions with several repositories need a setup script instead.